**Q: What's the setting called that makes a Claude Agent SDK agent answer in a fixed JSON shape? I'm porting code from TypeScript to Python and I'm not sure the name carries over.**

The name changes spelling between languages: `outputFormat` in TypeScript and `output_format` in Python. The value has the same two keys in both. Set `type` to `"json_schema"`, which selects structured outputs, and set `schema` to a JSON Schema object that defines the structure you want back.

```typescript
const schema = { type: "object", properties: { company_name: { type: "string" } } };

// in the argument to query()
options: { outputFormat: { type: "json_schema", schema: schema } }
```

```python
schema = {"type": "object", "properties": {"company_name": {"type": "string"}}}

options = ClaudeAgentOptions(
    output_format={"type": "json_schema", "schema": schema}
)
```

In both languages the option goes to `query()`, and the validated data comes back in the result message's `structured_output` field.